**Audit worksheet: which Claude SDK tool helpers shield `run` from bad input?**

Use this worksheet before enabling `eager_input_streaming` on tools built with the Tool Runner (beta). The option makes the Claude API stream a tool's input without validating it, so the helper that wraps `run` may be the last check before execution.

| Helper | What happens to bad input | Action |
| --- | --- | --- |
| TypeScript `betaZodTool` | Rejected before `run` | None extra |
| Python `@beta_tool`, typed parameters | Rejected before `run` | None extra |
| TypeScript `betaTool()` | `run` receives whatever was parsed | Fix required |
| PHP `BetaRunnableTool` | `run` receives whatever was parsed | Fix required |
| Java annotated classes | Missing required field passes | Fix required |
| Go struct tags | Missing required field passes | Fix required |
| Ruby `BaseTool` | Missing required field passes | Fix required |

Each "fix required" row has two acceptable resolutions. The tool can validate its input at the top of `run`, or it can leave `eager_input_streaming` off. The choice is made per tool.

Python's protection is conditional: it applies when the decorated function has typed parameters, so record whether each one does. The option itself is passed as `@beta_tool(eager_input_streaming=True)`.

For TypeScript tools, also note the installed SDK version. Both `betaZodTool()` and `betaTool()` accept the option in `@anthropic-ai/sdk` 0.136.0 and later. A project on an earlier release adds the field by spreading, as in `const tool = { ...betaZodTool({...}), eager_input_streaming: true }`. Accepting the option does not make `betaTool()` validate anything.